A freelance developer named Tomás inherits a half-finished Android shopping app with an embedded support chatbot. Commands passed between the web chat and the app seem to vanish, and he has no idea which part of the code to inspect first.

For Zoom Virtual Agent on Android, the Zoom plugin's Android reference map points to a starting place. The map belongs to the virtual-agent skill of that partner-built plugin in Anthropic's knowledge-work-plugins repository. It records that in the observed samples, bridge command routing centers around `commonHandler` JSON payloads. The bridge is the connection between JavaScript and the native Android layer, and routing decides where each command goes. Tomás can therefore begin with `commonHandler` and examine the JSON payloads it carries. The map also links Zoom's JavaScript events page: https://developers.zoom.us/docs/virtual-agent/android/javascript-events/